**I keep seeing "interleaved thinking" mentioned for Claude agents. What does it mean in plain terms?**

Interleaved thinking is the reasoning that Claude does between tool calls on Claude Platform. Once a tool hands back its result, Claude can consider that result before it calls another tool or writes its answer. An agent built this way revises its plan according to what it discovers instead of sticking to the plan it began with.

As an invented illustration, an inventory agent asked whether a product will sell out fetches weekly sales of 20, 35, and 61. Reasoning at that point lets it notice that sales are climbing, so an average would understate demand, and carry that into its later steps.